Development and release call for different credentials when a Swift app uses Claude through Apple's Foundation Models framework. For developing without App Attest, which the Simulator can't use, the Claude Console provides a Developer API key scoped to a single workspace. For shipping, the app needs either a proxy that you run on your own back end or App Attest. Both requirements come with Claude for Foundation Models, currently in beta.